**Q: I'm new to an in-house legal department. What kinds of tasks does Anthropic suggest a team like ours could use Claude for?**

Anthropic's guide "Claude for the legal industry" gives seven illustrative use cases for in-house legal departments. Two concern agreements: contract review and redlining against playbook, and NDA (non-disclosure agreement) triage and counterparty paper review. The list continues with privacy impact assessments and data subject requests, outside counsel billing review and matter management, and marketing copy and product feature review. It ends with board materials preparation and corporate governance tasks, and regulatory monitoring and compliance updates. The guide says Claude speeds up the drafting, giving counsel more time for work that requires judgment.